**`org_connector_domain_guard_updated`**

`org_connector_domain_guard_updated` names a compliance activity that the Claude API returns from `GET /v1/compliance/activities` as an `OrgConnectorDomainGuardUpdated` object. It records that an Enterprise admin changed whether connectors are restricted to verified domains. Besides `actor` and the common optional fields such as `id` and `created_at`, the activity carries a boolean field called `enforced`. This request lists only activities of that type:

```
GET /v1/compliance/activities?activity_types[]=org_connector_domain_guard_updated
```